"Disputed refusals" refers to one of the differences between Claude Opus 5.6 and Claude Opus 5.5. A refusal happens when a safety classifier declines a request and the response has `stop_reason: "refusal"`. If the application then tells Claude Opus 5.6 about the refusal and carries on, the model might say that the refusal looks mistaken. Anthropic suggests wording for describing the refusal to the model, and using it reduces such remarks.